A community radio station submits album blurbs to Claude as a bulk job, and its Go script simply sleeps for an hour before moving on. That guess is unreliable: with the Message Batches API on Claude Platform, most batches complete within 1 hour, but the maximum is 24 hours.

Asking the batch is the dependable approach. In the Go SDK, a batch has finished when its `ProcessingStatus` equals `anthropic.MessageBatchProcessingStatusEnded`. A polling loop fetches the batch with `client.Messages.Batches.Get`, stops on that status, and otherwise waits 60 seconds before fetching again. Printing `batch.RequestCounts.Processing` shows how many requests are still processing.

```go
for {
    batch, err = client.Messages.Batches.Get(ctx, batch.ID, anthropic.MessageBatchGetParams{})
    if err != nil {
        log.Fatal(err)
    }
    if batch.ProcessingStatus == anthropic.MessageBatchProcessingStatusEnded {
        break
    }
    fmt.Println("blurbs still processing:", batch.RequestCounts.Processing)
    time.Sleep(60 * time.Second)
}
```